# Textbook passage: setting up a controlled cost experiment

Measuring whether a two-model team saves money requires a control that differs from the team in structure only. The Claude Cookbook's orchestrator-pattern notebook of July 2, 2026 builds such an experiment on Managed Agents (beta) with the Python SDK.

The tools are held constant first. The team's `search-worker`, created by `client.beta.agents.create` on `claude-sonnet-5-5` by default, and the solo agent on `claude-fable-5-1` receive an identical list, in which everything is off except two web tools:

```python
BETAS = ["managed-agents-2026-04-01"]
web_tools = [
    {
        "type": "agent_toolset_20260401",
        "default_config": {"enabled": False},
        "configs": [
            {"name": "web_search", "enabled": True},
            {"name": "web_fetch", "enabled": True},
        ],
    }
]
```

The environment and the question are shared next. Below, `orchestrator` and `solo` are the two agents under test and `QUESTION` is the research task. Only the team's session carries a budget, here 1000 cents, or $10.

```python
env = client.beta.environments.create(
    name="research-fanout",
    config={"type": "anthropic_cloud", "networking": {"type": "unrestricted"}},
)
session = client.beta.sessions.create(
    agent=orchestrator.id,
    environment_id=env.id,
    budget={"type": "limit", "max_list_cost": {"currency": "USD", "amount": "1000"}},
    betas=BETAS,
)
solo_session = client.beta.sessions.create(agent=solo.id, environment_id=env.id, betas=BETAS)

client.beta.sessions.events.send(
    session.id,
    betas=BETAS,
    events=[{"type": "user.message", "content": [{"type": "text", "text": QUESTION}]}],
)
```

The same `user.message` goes to `solo_session.id` for the control run.

Rigor is the third constant, and it decides whether the comparison is fair or worthless. The notebook cautions that its frontier model, `claude-fable-5-1` by default, is economical when left to judge for itself: it reads one source for each fact and finishes with a small bill. Comparing that bill with the team's would price a lower-rigor product against a higher one. The solo agent's system prompt therefore demands at least two independent fetches for every fact, a re-fetch when sources disagree, and an explicit flag on each conflict in the answer.